**Idempotent runs of `daily-production-report`**

The `daily-production-report` skill, part of the Claude for Manufacturing plugin, defines its run as idempotent. Running it again for the same production day rewrites that day's report, and no second report is created. Chain 3, the plugin's overnight run of this report, emits it during the night so that the page exists before the plant's morning meeting. The trigger for that run belongs to the host and not to the plugin.